Trying to attach a Google Cloud project to a second Anthropic organization fails when a first organization already has it linked for Claude user profiles, which attribute requests to end customers. The same holds for AWS accounts that send user profile IDs to Amazon Bedrock. That refusal comes from the Verification Portal, which does not accept an account or project with an existing link to a different organization. Moving the link requires your Anthropic account team.